Missing prompt suggestions in Claude Code can trace back to the provider or to telemetry. These grayed-out predictions in the input depend on telemetry being on and on a claude.ai or Console account. Someone running on Microsoft Foundry, Amazon Bedrock, or Google Cloud's Agent Platform, or someone who disabled telemetry with `DISABLE_TELEMETRY` or another method, has a single way to enable them: `CLAUDE_CODE_ENABLE_PROMPT_SUGGESTION=1`. Editing the settings file won't help under those conditions, because `promptSuggestionEnabled` does nothing there.